Looking up a person, a company, a meeting or a segment of a recording each has its own tool when Claude works with meeting data: `search_persons`, `search_companies`, `search_meetings` and `search_recording_segments`. Alongside them sit `citation_search` and a general pair, `search` and `fetch`. These seven search and retrieval tools come from Grain, a meeting capture and transcription product that can be added to Claude from the Claude marketplace.